Suppose one textbook spread has to reach several audiences: you need a slide deck, and you need reading handouts written at three different levels. A single page of input is enough, because Claude Opus 5.5 reads it in detail and produces a finished file per audience. This is one of the example tasks in Claude Cowork, where it appears as adapting a standard textbook page to every reading level.